Her calendar shows two slots next week, one for each agreement that the CTO of a drone mapping startup expects to sign with Anthropic. The company runs its flight-log analysis tools across several linked Claude organizations on Claude Platform.

Only one acceptance is involved. A single set of terms covers both Enterprise Frontier Safeguards (EFS), which is in beta, and Enterprise Data Controls. In the Verification Portal, Anthropic's site for applying to programs, she confirms the program requirements and accepts the terms. The freed slot is best spent beforehand: the company can't undo acceptance itself, so she should first read what getting access changes for the organizations that it has linked. The program requirements can take time to meet, so preparation for them should also come before she accepts.